For a weekly inventory summary, a bike-shop chain's developer has drafted a script that wakes up, starts a run, sends the instructions and waits for the end. She would like to stop owning that loop.

Claude Managed Agents, Anthropic's hosted agent service, covers scheduled work with a deployment, and the deployment is created during setup. With the `ant` CLI she writes `deployments/<name>.md` and adds it to the same sync command:

```sh
ant apply agents/inventory.md environments/inventory.yaml deployments/inventory.md
```

With the SDK she calls `deployments.create()` with `schedule`, `initial_events` and `async_tools`, once the agent and environment IDs exist. Deployments are newer than the rest of Managed Agents, so she first verifies that her installed CLI or SDK exposes them.

Her runtime code then contains no session loop, because there is no per-run kickoff message left to send.